A Claude Managed Agents session that was started without a spend cap cannot be given one afterward. If spending needs a limit, decide that before sending `POST /v1/sessions`, since creation is the only point where a cap can be added. An existing cap stays editable: it can be raised, lowered or removed later. Under the `managed-agents-2026-04-01` beta, this create-only rule governs the `budget` field.